**Q: A teammate pasted a URL starting with `claude-cli://` into our team chat and called it a "deep link." What is that, and will clicking it make Claude start doing things right away?**

A deep link is a `claude-cli://` URL that opens Claude Code in a new terminal window. The URL can carry two things with it: a working directory for the session and a prompt to pre-fill.

Clicking one doesn't send the prompt. Claude Code places the link's prompt text in the input box and waits there. The prompt goes out only when you press Enter, so you get to see exactly what your teammate wrote first. For the link to open at all, Claude Code must already have registered its `claude-cli://` handler on your machine, which happens once you send a prompt in an interactive session there.